Three weeks after her company turned on Claude in Slack, Hana, who runs the events team, wants Claude's help in the team's private planning channel. The marketing channel created last week needs it as well. She assumes someone has to repeat the whole admin setup.

Nobody does. Claude Tag, which is Claude working in Slack channels on Team and Enterprise plans, offers only public channels for selection on its launch step. A private channel, or any channel added later, gets Claude through a Slack command run inside that channel:

```text
/invite @Claude
```

Hana runs it in the private planning channel, and it's run again in the new marketing channel. After launch, people can tag Claude in any channel it has joined.